Tool arguments and results aren't hidden end to end when a Claude Enterprise member uses an MCP server through an MCP tunnel. Between the member's app and Anthropic they travel like any other Claude request or response, outside the tunnel's TLS session. Credentials that your organization sends to Anthropic, such as an OAuth client secret or an MCP server token, are readable in the same place. The system able to read all of this is Anthropic's content delivery network (CDN).